Needing Claude Haiku 4.5 for customer requests settles which Google Cloud offering a company picks for Enterprise Frontier Safeguards (EFS), the feature that keeps customers' safety data in a bucket held by the company or the customer. The Google managed version of Claude Models on Google Cloud names only Claude Fable 5, Claude Fable 5.1 and Claude Fable 5.2 for customer traffic. A supported Haiku, Sonnet or Opus model calls for the other version, in beta on the Messages API: Claude Models on Google Cloud (Anthropic managed).